**Q: What happens to a session that's still running if someone archives the memory store it's using?**

The existing attachment continues, but the store rejects new memory writes, so that session's agent can no longer save anything to it. This applies to memory stores in Claude Managed Agents, which are in public beta under the `agent-memory-2026-07-22` header.

Archiving has three further effects. The store can't be attached to new sessions, its memories can't be created or updated, and the store itself can't be updated. None of this can be reversed, because no unarchive operation exists. If a running session still needs to record what it learns, let it finish before you archive the store.